**Questions and Answers for Agent Builders: Claude Sonnet 4 with 1M Tokens of Context**

*What did Anthropic say a longer context does for agents?*
In its August 12, 2025 announcement of a 1M token context window for Claude Sonnet 4, Anthropic listed context-aware agents among the use cases. The context window is the material that the model can consider in one request. Anthropic said that agents could stay coherent over hundreds of tool calls and multi-step workflows while carrying complete API documentation, tool definitions and the history of their interactions.

*Did any company describe using it in an agent?*
Yes. iGent AI, based in London, builds the software engineering agent Maestro, which is described as an AI partner that turns conversations into executable code. Sean Ward, CEO and Co-founder, said that Claude Sonnet 4 with 1M token context had supercharged Maestro's autonomous capabilities. In his words, "This leap unlocks true production-scale engineering—multi-day sessions on real-world codebases—establishing a new paradigm in agentic software engineering."

*How can the expense of long prompts be reduced?*
Anthropic pointed to two features. Prompt caching, when paired with Claude Sonnet 4's long context, can cut latency as well as cost. Batch processing also works with the 1M window, and Anthropic put the saving at an additional 50%.

*Were there plans to extend long context further?*
At the time of the August 2025 announcement, Anthropic said that it was exploring how to bring long context to other Claude products. It did not say which products were under consideration.